Rate limiting in the Claude Enterprise Analytics API is counted per organization. All Analytics API keys that the organization holds draw on one allowance, and so do all endpoints in this API, from user activity to cost reports. By default the allowance is 60 requests per minute. An organization whose use case needs a higher rate can ask its Anthropic account team about adjusting the limit.